**When Claude Code links a skill, plugin, or folder to malware**

If Claude Code tells you that an item comes from a known malware source, the step to take is written in that same message, so do what it says. The item can be any of three kinds: a skill, a plugin, or a folder. You can recognize this Claude Code message by the words `because it's from a known malware source`.